# Briefing: Pyvar Arch API Gateway

Pyvar Arch API Gateway is a plugin listed in the Claude plugin marketplace on claude.com. The marketplace files it under three categories: Engineering, APIs and Code.

**Stated scope.** The listing's one-line summary reads: "Arch: FastAPI, Pydantic v2, JWT and API-key auth, orjson, rate limiting, OpenAPI". The leading word marks the subject as architecture, and six topics follow it. Two of them, FastAPI and Pydantic v2, appear again in the description of the plugin's contents. Authentication is named in two forms, JWT and API key. The remaining topics are orjson, rate limiting and OpenAPI.

**Contents.** The plugin includes one skill, named `pyvar-arch-api-gateway`. According to the listing, the skill holds architecture notes for contributors to the pyvar codebase, which is located at github.com/fibtecltd/pyvar. The notes explain how the pyvar API gateway is built. Among the subjects they take up are the gateway's FastAPI routers, its route conventions and its Pydantic v2 request models.

**Developer tier.** The listing shows the developer tier as Verified. In the Claude marketplace, Verified plugins come from developers whose identity Anthropic has verified, so the label on Pyvar Arch API Gateway is a statement about the identity of the plugin's developer.